The pia-generation skill in Anthropic's privacy-legal plugin (claude-for-legal repository) tells Claude to write a Privacy Impact Assessment (PIA) using the seed PIA structure captured in the plugin's config CLAUDE.md. The seed PIA is an assessment the team is happy with, read during the plugin's cold-start interview. Only if no structure was captured does the skill's own default template apply. Claude is also told to prepend the work-product header from the `## Outputs` section of `~/.claude/plugins/config/claude-for-legal/privacy-legal/CLAUDE.md`, and that header differs by user role.